**Q: Light-mode base colors for the Claude for Manufacturing house look?**

The artifact style guide defines them as CSS custom properties on `:root`. Primary text is graphite `#1A1D21`, the page background is cool grey `#F2F3F5`, and cards sitting on that background are white. Hairline borders and rules use `#D6D9DD`. The primary accent is a drawing blue, `#1F5C8B`, with a lighter tint, `#E4EDF4`, for pills and highlights. The semantic status colors are defined separately from these six.

```css
:root {
  --ink: #1A1D21;          /* primary text, graphite */
  --paper: #F2F3F5;        /* page background, cool grey */
  --paper-raised: #FFFFFF; /* card surfaces sitting on --paper */
  --line: #D6D9DD;         /* hairline borders and rules */
  --accent: #1F5C8B;       /* primary accent, drawing blue */
  --accent-soft: #E4EDF4;  /* accent tint for pills and highlights */
}
```